Suppose February 16, 2027 arrives, Claude Code's built-in safety check ends, and the provider still doesn't review Claude's actions for a model your users depend on. An administrator of Claude Desktop on 3P with Microsoft Foundry should then take Auto mode away, which clears it from the Claude and Code tabs after each person quits the app and opens it again. This is done by switching off `autoModeEnabled`, shown as **Allow Auto mode**.